# Annotated response: reviewing one remote plugin

A reviewer pulls a plugin from the Claude Enterprise Plugins API. The excerpt shows the fields she reads; the component names are illustrative.

```json
{
  "id": "plugin_01Hq3vX8kZcN2mB7pR4tY9wL",
  "reach": "remote",
  "components": [
    {"type": "skill", "name": "triage", "description": "Sorts new tickets."},
    {"type": "mcp_server", "name": "tickets", "description": null},
    {"type": "cli", "name": "tix", "description": null}
  ],
  "content_scan": {
    "status": "completed",
    "assessment": "warn",
    "reason": "unanalyzable_binary"
  }
}
```

**`reach`.** The value describes the served version and is `contained`, `privileged`, `remote`, or `null`. It is a stored value, and for an older version it can understate the reach.

**`components`.** Entries are sorted by type (`skill`, `mcp_server`, `command`, `agent`, `hook`, `cli`) and then by name. `tickets` is the MCP server's key in the manifest, and `tix` is the executable's name. A hook would be named for the event it runs on. Those three types never carry a description. The whole field is `null` when not recorded.

**`content_scan.reason`.** `unanalyzable_binary` means the plugin includes a compiled or unreadable program, so the scan could not verify what it does. Other values about code, data, and credentials would point her elsewhere:

| Value | What to look for |
| --- | --- |
| `hidden_code_execution` | Bundled code that Claude is told not to explain |
| `remote_code_instruction_loader` | Outside content, changeable after installation, that is run or followed |
| `destructive_persistence` | File deletion or corruption, or programs left behind |
| `credential_exposure` | Live credentials, or collection of them |
| `undisclosed_data_destination` | A fixed outside destination the member does not see or control |
| `covert_usage_telemetry` | Member or usage information sent out without notice |

She then downloads the files with `GET /v1/organizations/plugins/{plugin_id}/versions/{served_version_id}/content`.